**Decision guide: placing a tool result after you drop a Claude response**

Async tools on the Claude Messages API give a call several possible results: a first running result (`status: "running"`, sent right away), optional progress updates (later running results that carry output), and a final result. Sometimes an application omits one of Claude's responses from `messages`, because the response was empty or because `max_tokens` truncated it partway through a tool call. The history then still ends with the `user` message sent last, and any new result belongs in that message. Since one message may hold just one result per call, start by inspecting what it already has for the call.

**Does the message have no block for this call?** Append the new result. This holds whether the new result is running or final.

**Does it have the call's first running result?** Check the new result.

- If it is final, swap the old block for the new result by itself. Carry over whatever names the work, such as a job ID.
- If it is still running, change nothing and hold the new output back, because a first running result isn't a place for output. The output can go in the final result. To deliver it earlier, repeat the request and send it as a late result once Claude has responded.

**Does it have a progress update?** Build one replacement block that contains both the earlier output and the new output, and give it the new result's `status`. A plain overwrite would discard what the update said.

In every case, the other blocks in the message stay untouched.